**Q: Dusting off a summarizer that nobody has touched since Claude Opus 4.1. I figured swapping the model ID to `claude-fable-5-2` was the whole job. Am I wrong?**

Yes, more than the ID has to change. A stop reason is the value that tells your code why a response ended, and code from Claude Opus 4.1 or earlier has to start handling two of them on Claude Fable 5.2: `refusal` and `model_context_window_exceeded`.

Two beta headers from that period also come out of your requests:

- `token-efficient-tools-2025-02-19`
- `output-128k-2025-02-19`

Then compare the summarizer's prompts with Anthropic's prompting best practices. Those items belong to the Claude Opus 4.1 group only. The extra steps for Claude Opus 4.5, 4.6 and 4.7 or earlier apply to your code too.